The GitHub MCP server and the `github_repository` session resource divide the GitHub work in Claude Managed Agents (beta). A session is one running instance of an agent with its own sandbox, and the resource mounts a repository into that sandbox. The MCP (Model Context Protocol) server is what the agent connects to when it makes pull requests. Mounted repositories are also cached, which means a later session that uses the same repository starts faster.